**Service account key: anything extra to send?**

*We're switching our C# worker to a service account key. A colleague says some keys need a second identifier on requests but can't remember which keys or what identifier.*

Your colleague means the workspace ID. The rule depends on the key's scope: when an API key is a personal or service account key scoped to the organization, set the workspace ID in the `anthropic-workspace-id` request header. So find out whether the new key is organization-scoped, and if it is, include that header on the worker's Claude API requests.

The Anthropic C# SDK has a per-request option for selecting the workspace. It is described under "Select a workspace" on the Developer API keys page.